**We use Claude through a cloud platform. Can we just accept the ZDR terms?**

*Question:* Anthropic told us our customers apply directly for zero data retention. Our traffic runs on a cloud platform, so I assumed we'd accept the terms and then create profiles and links on the cloud side.

*Answer:* Both assumptions need adjusting. Contact your account team before your admin accepts the Platform Zero Data Retention terms, because the team might have to set up access first. Also, using a cloud platform doesn't change where profiles and links come from. You still create user profiles (one per end customer) and enrollment links (the links from which end customers apply to Anthropic for zero data retention, or ZDR) from an organization on the Claude API.